**I've had the old QuickBooks connector hooked up to Claude for a while, and a colleague of mine uses QuickBooks Labs. What do we each have to do to get onto the new plugin?**

For you, as a user of the older QuickBooks connector, there are two steps: add the Intuit QuickBooks plugin in Claude, then sign in with your Intuit account. Your colleague on QuickBooks Labs will need to sign in again.

The plugin, available in the United States on web and desktop, is found by searching for "QuickBooks" at claude.ai/plugins. If your Claude plan is Team or Enterprise, an Owner or Primary Owner needs to add the plugin and connector first.